**Getting access to the new Claude projects on Pro, Max, or Ultra**

*I'm on Pro and my friend on Pro already has the new projects experience, the one with parallel cloud threads. Mine looks the same as always. Did I miss a step?*

Probably not. The new version of Claude projects is a beta that Anthropic is releasing in stages, so two people on the same plan may not have it at the same time. The rollout covers the Pro, Max, and Ultra plans, and it applies in chat, Cowork, and Claude Code.

Your plan is one of those included. If access hasn't reached your account yet, you can join the waitlist.